A Claude Max subscriber who bought $250 of discounted usage credits early in the month and needs more can simply buy again. Repeat purchases are allowed until the month's total value reaches $2000, the limit shared by Pro, Max, and Ultra; on Team plans the total can reach $3000. Within those amounts, there is no restriction on how many usage bundles are purchased in one month.